**Q: Do all edits to a Claude Motion animation have to go through prompting, or can I tweak it by hand?**

Both routes are open. In Claude Motion, a beta feature on Team and Enterprise plans, the first option is to ask Claude for changes in the chat, with requests like "Slow down the second scene" or "Change the Q3 number to 18%." The second is to adjust the animation yourself in the editor. Since the animation is code, changing one detail such as a word, a number, or the timing leaves the rest of the animation the way it was.